**The `limit` parameter of List External Keys**

`limit` is an optional numeric query parameter on the Claude API's beta List External Keys endpoint (`GET /v1/organizations/external_keys`). It sets how many external key configs are returned per page. When it is omitted, the page size is 20. The smallest allowed value is 1 and the largest is 100.

```bash
curl "https://api.anthropic.com/v1/organizations/external_keys?limit=50" \
    -H 'anthropic-version: 2026-10-21' \
    -H "Authorization: Bearer $ANTHROPIC_API_KEY"
```